Kwame, a data analyst writing his first script against the Claude API, expects one string of text back. He prints the reply and finds several pieces, and only some of them hold words he would show his manager.

A reply from the Claude API comes in pieces called blocks, and it can include more than the answer that people read. Two kinds are common:

- Thinking blocks contain Claude's thinking before the answer.
- Text blocks contain the answer.

With Claude Opus 5.6, thinking blocks look empty by default, though they still contain the full thinking in encrypted form. So Kwame treats display and storage differently. For his manager, he shows only the text blocks. For a continuing conversation, he saves every block exactly as Claude sent it and sends them all back with the next message.